**I've never shopped for groceries through an AI before. With the Carrefour plugin for Claude, do I have to type out an exact shopping list first, or can I start with something vaguer?**

You can start from an idea. The French-language listing for the Carrefour plugin in the Claude marketplace names three starting points: a recipe idea ("une idée de recette"), an upcoming event ("un événement à venir") and a full grocery shop ("le plein de courses"). You ask Claude about any of these, and, according to the listing, the plugin turns the idea into a shopping cart. The listing files this under effortless planning, in these words: "Planifiez sans effort : transformez une idée en panier, en un instant."